**When a swapped SSH host entry goes missing until Claude Desktop restarts**

The old SSH host entry is gone right away, yet the new one isn't active until the app restarts. In Claude Desktop 20.24353.0 or later, this gap appears when an administrator, working through the admin console or a bootstrap server, bundles the swap with some other setting change that requires a restart. Sent on its own, the swap is a single edit that a running app picks up with no restart. The setting being edited is `sshHostAllowlist`, which names the hosts allowed for SSH remote sessions.